`claude_plugin_created`, `claude_plugin_version_created` and `claude_plugin_updated` split plugin publishing in Claude Enterprise into three Compliance API Activity Feed events. The first is emitted when an upload (through the Plugins API or in claude.ai) or an accepted request to publish creates a plugin. The second is emitted whenever a version is stored. The third is emitted when an existing plugin receives a newly uploaded version. A plugin that a Git synchronization creates is the exception and emits `claude_plugin_version_created` alone.